Legacy accounting software is being ported to a new programming language by a small firm, which uses Claude Sonnet 4.6 to rewrite very large source files. Some rewrites run to around 200K tokens, so a developer chops each file in two and stitches the halves together, often with mismatched variable names at the seam.

The 128K output ceiling he is working around is the limit of the synchronous Messages API, where a call returns its answer directly. The Message Batches API offers a higher one in beta: a batch request to `claude-sonnet-4-6` that carries this beta header can produce up to 300K output tokens.

```
output-300k-2026-03-24
```

Both parts are needed, the batch route and the header. With them, a 200K-token rewrite fits in a single response, and the splitting code can go.